**Case study: a reorganization reaches the admin list through the Claude Admin API**

A company restructured its engineering group, and the HR system's export changed overnight. Two of the three admins in its Claude Console organization no longer appeared under the expected team, and the third was listed with a lower role.

An engineer with the admin role was about to run the usual sync script, which copies members and roles from HR using the token she gets by signing in with the `ant` CLI. That token can *manage admins*: invite one, give a member the admin role, or change or remove an admin. Only some credentials can. A token from a federation rule cannot, even with the `org:admin` scope.

She read the script before running it and found no special handling for admins. With her credential, it could have removed two admins through `DELETE /v1/organizations/users/{user_id}` and tried to demote the third through `POST /v1/organizations/users/{user_id}`. The Admin API would have refused only the step that left no admin at all, returning a 400 with `cannot_remove_last_rbac_role` in `error.details.error_code`.

Her changes to the script:

1. Skip admins during the sync and list them for a person to review.
2. When the only admin really must be removed or demoted, make someone else an admin first.
3. On a 400 with no error code for a request about an admin, stop and print a checklist: can this credential manage admins, and, if IP allowlisting is on, is the sending address on the list?

The third change ends with one more line of advice. When both checks pass and the 400 remains, the organization might not support managing admins through the API, so the operator should try the Claude Console.